Amazon Bedrock and Vertex AI differ from the Claude API in how they report exhausted JSON output schema compilation time on Claude Opus 5.6 and Claude Sonnet 5.6. On those two platforms the status is 529. The Claude API answers the same condition with a 429, under the error code `schema_compilation_rate_limit_exceeded`. The limit is also more likely to be hit on Bedrock and Vertex AI, even with one schema, so requests there should be sent more slowly.